**Our simulator logs show actions called "attach" and "unknown". Nobody on my team remembers Claude doing either of those. What are they?**

Both are expected values of `sdk_host.action` on Claude Code's `claude_code.host.mobile_simulator.action` OpenTelemetry event (v2.1.213 or later), which records what Claude Desktop's built-in iOS Simulator tools handled. Usually the attribute holds the name of the simulator action, such as `"tap"`.

An `"attach"` action can be recorded by Claude Desktop without Claude requesting it. This happens when Claude Desktop connects to a simulator for a `launch` call that needs the user's approval. The value `"unknown"` is used for some invalid calls, for instance a call that names two devices. If you count the actions Claude requested, keep in mind that `"attach"` entries may not be among them.